Two styles coexist in a crowdfunding platform's Ruby code: some modules send Claude Managed Agents (beta) requests as plain hashes, and others build the SDK's model objects. The maintainer wants to know which style needs edits for Ruby SDK v2 and Claude API version `2026-10-21`.

Hashes need none, and their `type` keys remain required. Model instances get simpler, because a required `type:` with one possible value now has a default and may be omitted.

```ruby
# Hash: keep every type
client.beta.sessions.events.send_(
  session.id,
  events: [{type: "user.message", content: [{type: "text", text: "Hello Claude!"}]}]
)

# Model instance: type: is optional
Anthropic::Beta::Sessions::BetaManagedAgentsTextBlock.new(text: "Hello Claude!")
```

The default also reaches `client.beta.sessions.resources.add`, whose `type:` keyword can likewise be left out.